**Can I just forward the `state` Claude gave my connector when I call `auth.claude.com`? It's already unique.**

No. Connector sign-up with Claude (beta) involves two separate requests, one nested in the other. Claude's request asks your authorization server for account access. Your sign-in request asks `auth.claude.com` who the person is. Nothing from the first should be reused in the second, and that includes its `state`.

Build your sign-in request this way:

- Use the redirect URI that points to your authorization server.
- For `state`, send the random value under which you saved Claude's request in the browser session.
- Store your `nonce` and code verifier under that same random value.

When the person returns, your `state` leads you back to the saved request. Claude's own `state` is used when you redirect back to complete Claude's request.